**Checklist before shipping a GitHub-backed Managed Agents session in Go**

Use these checks for a Go service that starts Claude Managed Agents sessions which both mount a repository and use the GitHub MCP server. All settings in the first five items belong to a single `client.Beta.Sessions.New` call with `anthropic.BetaSessionNewParams`.

- [ ] **Agent.** An existing agent is referenced by its stored ID: `Agent: anthropic.BetaSessionNewParamsAgentUnion{OfString: anthropic.String(agent.ID)}`. The agent is created during setup and never per request.
- [ ] **Environment.** `EnvironmentID: environment.ID` is set.
- [ ] **Vault.** `VaultIDs: []string{vault.ID}` points to the vault (credential store) containing the GitHub MCP credential.
- [ ] **Async tools.** The call includes `AsyncTools: anthropic.BetaManagedAgentsSessionAsyncToolsParamsUnion{OfEnabled: &anthropic.BetaManagedAgentsSessionAsyncToolsEnabledParams{}}`.
- [ ] **Code access.** The repository is mounted through `Resources`, typed `[]anthropic.BetaSessionNewParamsResourceUnion`, with the `OfGitHubRepository` variant filled in. That entry has its own `AuthorizationToken`, separate from what the vault holds.
- [ ] **Token replacement.** The service can swap the repository's token on a session that already exists.

The last item takes two calls, a list to learn the resource ID and an update to send the new token:

```go
listed, err := client.Beta.Sessions.Resources.List(ctx, session.ID, anthropic.BetaSessionResourceListParams{})
if err != nil {
    panic(err)
}
repoResourceID := listed.Data[0].ID

_, err = client.Beta.Sessions.Resources.Update(ctx, repoResourceID, anthropic.BetaSessionResourceUpdateParams{
    SessionID:          session.ID,
    AuthorizationToken: "ghp_your_new_github_token",
})
if err != nil {
    panic(err)
}
```

`listed.Data[0]` is simply the first resource returned, so a session with several resources calls for choosing the intended entry.